**Connecting Claude to a website-building platform**

A person who wants Claude to work on a professional website needs a link between Claude and the platform where that site is built and run. For sites made on Webflow, the Claude marketplace listing names that link: Webflow MCP, which connects Claude directly to the platform. The listing characterizes Webflow itself as "a visual platform for building and running professional websites."